Weights that add up to 94 or 108 in a trade-study matrix could mean one of two things: someone made a typo, or someone deliberately signaled that something was left out. Quietly rescaling them to 100 would choose between those readings without anyone having been asked. For that reason, the required response to a weight total other than 100 is to show the total, halt and put the question to the user. This rule against silent normalization is given to Claude by the trade-study-report skill in Anthropic's Claude for Manufacturing plugin.